**My script runs 30 prompts through our Claude-powered FAQ bot and saves every response to a folder. Does that count as an eval yet?**

Not quite, because the grading step is missing. An eval of a Claude-powered app has three parts: input examples, a way to run the app on each input, and a way to grade each output. You have the first two.

The grader takes the app's output for one input and converts it into a result, which is either a score or a pass/fail. All 30 of your inputs need such a grade. How the grader works depends on the output: a constrained answer can be checked programmatically, while open-ended prose calls for a judge. Either way, each case ends with its own score or verdict.